**When to test whether memory saves happen in time**

An agent that keeps notes in memory files can lose a detail if a tool result is cleared before the detail is written down. With context editing (beta) and the memory tool on the Claude API, a warning near the clearing threshold ordinarily tells Claude to save what matters. Two models do not receive it from the API, so the timing of saves should be checked by testing the workflow. Those models are Claude Opus 5.6 (`claude-opus-5-6`) and Claude Sonnet 5.6 (`claude-sonnet-5-6`).